**Q: My understanding is that pushing my own messages into the tool runner cancels the pending tool call in any SDK, so that's my approval step. Correct?**

Only in some SDKs. For human approval of destructive Claude API tool calls, the recommended design is a manual loop that gates inline before calling the function. On the beta tool runner:

- **TypeScript, PHP:** `pushMessages` stops the function only if you push a `tool_result` for every call.
- **Java:** `runner.setNextParams(...)` stops it.
- **Ruby:** `runner.feed_messages` inside `each_message` stops it, but `max_iterations` doesn't count those turns.
- **Python:** the function still runs after `runner.append_messages`. A `break` stops it but leaves the call pending, so call `runner.close()` first.
- **C#:** `runner.PushMessages(...)` doesn't stop it. Gate in `Run` and return a "user declined" result.
- **Go:** `AppendMessages` doesn't take over, so gate in the tool's handler.